Adaeze qualified as a lawyer abroad and is now preparing for a US bar exam. When Claude asks whether she is a 1L, 2L, 3L or LLM, none of the choices describes her.

The setup skill of Anthropic's law-student plugin, `/law-student:cold-start-interview`, names her case, along with non-US law schools, JD/LLM hybrids, dual degrees, part-time evening programs, self-study for a non-UBE state, visiting scholars and PhD candidates auditing courses. She should say that the options don't fit. The skill then has Claude ask her to describe, in her own words, what she is studying, her schedule and what is coming up. Claude skips or adapts questions that don't apply, builds the profile from her description, and flags which template fields were filled, adapted or left empty.

The skill's reasoning: "A profile built from a forced fit is worse than a sparse profile built from what's actually true."